**Four mistaken beliefs about Slack channel setup in the Claude Tag API**

These corrections apply to the Claude Tag API beta, which only Claude Enterprise organizations can use (header `anthropic-beta: experimental-claude-tag-2026-10-21`). A setup request sets a Slack channel up and then applies its settings.

**"An `invalid_request_error` means that no channel was created."** Naming a model that the organization isn't offered can produce that error type with the message "settings.model: must be a model the organization is offered". In that response, `error.details` has `error_code` set to `slack_channel_set_up_settings_refused`, along with the `slack_channel_id` of a channel that is now set up.

**"All channel setup errors share one status."** There are three codes and three statuses: `400` for `slack_channel_set_up_settings_refused`, `404` for `slack_channel_set_up_environment_not_found`, and `409` for `slack_channel_set_up_settings_conflict`. What they share is their meaning, which is that setup succeeded and applying the settings failed.

**"A `409` means that one of my settings is wrong."** It reports that another change overlapped the request. The message is one of three, and "place" means a channel or workspace:

```text
the settings changed while this request ran; read them again and retry
the place was removed while this request ran; read it again and retry
the channel changed while this request ran
```

No setting was stored, apart from the reply mode exception, and the returned channel ID isn't dependable. Repeat the setup request if it's still wanted.

**"A refused second setup wipes the channel's settings."** For a channel that's already set up, the request works like an update and returns an update's errors. The stored settings stay as they were after a refusal, again apart from the reply mode exception after a `409`.